An environment variable that switches off feature-flag evaluation can keep Claude Code from starting Remote Control, its feature for continuing a local session from a phone, tablet or browser. On versions older than 2.1.154, this setup yields the message "Remote Control is not yet enabled for your account". From 2.1.154 on, Claude Code reports "Remote Control requires feature-flag evaluation" and includes the name of the variable it detected, so read the complete message to learn which variable is responsible.